**Gateways that run their own sign-in for Claude Desktop on 3P**

Some self-hosted LLM gateways handle sign-in themselves and serve the path `/.well-known/oauth-authorization-server` under their base URL. For such a gateway, an administrator of Claude Desktop on third-party (3P) should not fill in the gateway SSO identity provider object, which exists for external providers. That object is `inferenceGatewayOidc`, a deprecated key that still works, and in this case it stays unset.